Beyond Zoom's official samples, the Zoom plugin's zoom-apps-sdk skill names one community resource in its table for developers of Zoom Apps, the web apps that run inside the Zoom client. The entry is of type Library and is described as the Zoom App Complete Connection Library. It is hosted on GitHub under the name `harvard-edtech/zaccl`.